**Am I right that Kowalah's customer-interviews skill is about an ongoing programme, and covers more than why people first bought?**

Yes on both counts. According to the Kowalah plugin's listing in the Claude marketplace, `customer-interviews` helps run, improve or set up a standing programme of customer interviews, organised by persona. Its description opens with the question "When did we last talk to customers about why they bought?", but the scope is wider than the first purchase. The interviews cover four things: why people buy, why they expand, why they renew and why they leave.